Ravi, a tech lead, collected his team's endpoint naming rules into a Claude Code skill and added `context: fork`, hoping to keep the main conversation tidy. Each time it runs, nothing useful comes back.

`context: fork` starts a separate subagent and gives it the skill content as its prompt, so it only makes sense for skills with explicit instructions. Ravi's file says, in effect, "use these API conventions" and names no task. The subagent receives the guidelines but has no actionable prompt, and it returns without meaningful output.

He can drop `context: fork`, or keep it and state a job:

```yaml
---
name: api-review
description: Check endpoints against team conventions
context: fork
---

Conventions: endpoint paths use lowercase plural nouns.

Find every route definition and list those that break this rule, with file references.
```